Match-day notifications for an amateur football club have to fit on a phone's lock screen. The club's Python script limits the length of Claude's output and ends it at markers kept in a variable called `STOPS`. It was written for Text Completions and passes `max_tokens_to_sample=256` and `stop_sequences=STOPS` to `client.completions.create()`.

Since that method is gone from the `anthropic` Python SDK 1.x, the call moves to the Messages API, where only one of the two arguments is renamed. The output cap is called `max_tokens=` on `client.messages.create()`, so `max_tokens_to_sample=256` is written as `max_tokens=256`. The `stop_sequences=` argument carries over under the same name:

```python
message = client.messages.create(
    model="claude-opus-5-6",
    max_tokens=256,
    stop_sequences=STOPS,
    messages=[{"role": "user", "content": "Announce Saturday's kickoff."}],
)
```